An ID copied from one Claude organization shouldn't be used to name a rate limit group in another, because the identifiers vary by organization. Look the group up wherever the change will be made. Two listings in the Rate Limits API (part of the Admin API) supply it: the organization listing, in the entry's `id` field, and the workspace listing, in the entry's `rate_limit_id` field. Whichever is used, the value fills `{rate_limit_id}` in `POST /v1/organizations/workspaces/{workspace_id}/rate_limits/{rate_limit_id}`, a call that Claude Platform on AWS doesn't provide.